**Writing a structured outputs schema as literal JSON in Rust**

Some schemas exist as JSON and not as a Rust type. The Claude Rust SDK lets such a schema be written inline and sent for structured outputs, which make Claude's response follow it. Leave out unsupported features, since they trigger a 400 error, and close each object with `"additionalProperties": false`.

```rust
use serde_json::json;

let format = JsonOutputFormat::new(json!({
    "type": "object",
    "properties": { "urgent": { "type": "boolean" } },
    "required": ["urgent"],
    "additionalProperties": false,
}));

let params = MessageCreateParams::builder()
    .model(Model::ClaudeOpus5_6)
    .max_tokens(1024)
    .messages([MessageParam::user("The server room is flooding.")])
    .output_config(OutputConfig::new().format(format))
    .build();
```

`serde_json`'s `json!` macro expresses the schema, `JsonOutputFormat::new()` wraps it, and `.output_config(OutputConfig::new().format(format))` adds it to the builder.